Storage planning falls to Ingrid, an infrastructure lead, who wants to estimate how much disk space a batch of items from Claude chats will take before she downloads any of them.

She can read the size from metadata. In the Claude Compliance API, this request returns an `ArtifactRetrieveResponse` object, which describes an artifact version without including its body:

```
GET /v1/compliance/apps/artifacts/{artifact_version_id}
```

One of its fields is `size_bytes`, a number that gives the size in bytes of the artifact content when encoded as UTF-8. The unit is bytes of UTF-8 text, which is a different measure from a character count. Ingrid requests the metadata for each artifact version in her batch and adds up the `size_bytes` values, and she fetches the bodies afterward from the sibling `/content` endpoint.